**Two features sound alike to me: Programmatic Tool Calling and Code Execution. Which one covers file uploads, and which one has code calling tools?**

File upload belongs to the Code Execution tool. That Claude Platform tool also covers container reuse, along with its own setup and response handling.

Tools being invoked from code is Programmatic Tool Calling, abbreviated PTC. It works under a script execution model and has its own setup. There is also guidance on when PTC pays, so check whether your workload fits before adopting it.

To sort them by need: uploading a file or reusing a container points to the Code Execution tool, and invoking tools from code points to PTC.